**Support ticket: retiring an unused plugin while the encryption key is down**

*Environment: Claude Enterprise, Plugins API, organization with a customer-managed encryption key that is currently unavailable.*

**Request from Priya, workspace administrator:** I believe nobody uses our old "expense-helper" plugin. I tried to delete it and got `400 cmek_key_disabled`. Is it half removed? The sales group still has access to it.

**Reply from the platform team:**

It was not deleted. The plugin is in the library marketplace, the marketplace that the organization's first upload creates. Before such a plugin can be removed, its skills must be withdrawn from claude.ai, and that withdrawal requires the encryption key. The delete will stop failing for this reason after the key is restored.

You can work on access today, because installation settings (the controls for who can use an organization-owned plugin) operate normally during the outage. Start by reading the current settings, then set or remove the one for sales:

```
GET    /v1/organizations/plugins/{plugin_id}/installation_settings
POST   /v1/organizations/plugins/{plugin_id}/installation_settings/{target}
DELETE /v1/organizations/plugins/{plugin_id}/installation_settings/{target}
```

Targeting sales takes that group's `rbac_group_` ID. Look it up with the group endpoints in user management. Your Enterprise Admin API key needs `read:plugins` for the `GET` and `write:plugins` for the other two.

Before you retry the delete, test the belief that the plugin is unused. The Plugins API will not tell you how often members use a plugin or its skills. That reporting for Claude Enterprise is in the Analytics APIs.